Enterprise Frontier Safeguards on Claude Models on Google Cloud (Google managed) is arranged through your Anthropic account team. This beta Zero Data Retention (ZDR) offering, EFS for short, is not currently available on that platform if you have a Business Associate Agreement (BAA) with Anthropic. For Claude Opus 5.6, EFS there might not write data to your bucket, and eligible customers can qualify for ZDR without one. Ask the account team to confirm ZDR for Claude Opus 5.6 before relying on it, even if you have a bucket.